**Questions and answers on Zoom Phone user scope names**

*Where are these scopes listed?*
They appear in `skills/oauth/references/granular-scopes.md`, an OAuth reference file in the Zoom plugin at `partner-built/zoom-plugin` in Anthropic's knowledge-work-plugins repository. The file maps Zoom API endpoints to granular OAuth scopes, attributes its content to developers.zoom.us/docs/integrations/oauth-scopes-granular/, and includes Zoom Phone tables named Sites and Users.

*Do the three calling plan scopes share one resource name?*
No. Assigning a calling plan to a user is `phone:write:calling_plan` and updating it is `phone:update:calling_plan`, yet unassigning it is `phone:delete:users_calling_plan`. Each of the three is available without a suffix, with `:admin` and with `:master`.

*Are reading one user and listing users covered by the same scope?*
They are listed under different scopes. A user's profile is read with `phone:read:user`, `phone:read:user:admin` or `phone:read:user:master`. Listing phone users requires `phone:read:list_users:admin` or `phone:read:list_users:master`, and the file gives no unsuffixed version of it.

*Which scope changes a profile?*
Updating a user's profile is mapped to `phone:update:user`, `phone:update:user:admin` and `phone:update:user:master`.

*How are a user's customized outbound caller ID numbers named?*
Adding phone numbers uses `phone:write:user_customized_number` and removing them uses `phone:delete:user_customized_number`. The listing scope inserts `list_`, giving `phone:read:list_user_customized_number`. All three can be unsuffixed or end in `:admin` or `:master`.